**`scope` in a `connector_scope` resource**

`scope` names the OAuth scope that an RBAC (role-based access control) Role may receive when tokens are minted for a connector. It is a field of `connector_scope` resources in the Claude API's List RBAC Role Permissions response, available to Claude Enterprise organizations only. It follows the same encoding rule as `tool_name` on `connector_tool` resources: a value containing characters outside `[a-zA-Z0-9_-]`, or colliding with a reserved form, appears server-encoded in a stable `{prefix}_{32-hex}` form. Because OAuth scopes routinely contain `:` and `/`, most appear encoded.